Step 3b, "Calculate Derived Metrics," is a stage in the tear-sheet skill, which belongs to the partner-built S&P Global plugin in Anthropic's anthropics/financial-services GitHub repository. It begins only after data collection is complete and the intermediate files, the on-disk copies of retrieved S&P Capital IQ data, have been written. Claude is told to read all of those files back into context and compute every derived metric in a single dedicated pass. The step is calculation-only, so Claude makes no new MCP queries to the S&P Global tools while it runs.